**Our bot's pushes fail the Claude Security GitHub Action. Setting `allowed_bots` to `*` should be a harmless fix, shouldn't it?**

It is not harmless, and Anthropic says never to use `*`. The `allowed_bots` input is a comma-separated list of the apps and bots whose events may start a scan. It is empty by default, and the job fails for any app that is not listed. Anyone whose text can make a listed app push can steer a scan, so name only apps you trust.

Two related inputs both default to `false`. `scan_drafts: true` has draft pull requests scanned, and `dangerously_scan_external_branches: true` lets the job go on for an external branch.